**Resources that an MCP client can download unaided**

Some data that an MCP server lists as a resource, meaning URI-identified context for a language model, lives on the web where the client can retrieve it independently. The client doesn't have to go through the server to obtain the contents. That situation is the one for which the 2026-07-28 Model Context Protocol specification intends the `https://` URI scheme. Servers SHOULD reserve `https://` for exactly this case and pick a different scheme whenever the client depends on the server to read the content.